Priya's Mac app for live tutoring sessions stopped connecting on a Monday morning, and she wanted a short list of things to rule out before spending the day in a debugger. Her app is built on the Zoom Video SDK, and a document exists for this moment: the Video SDK macOS 5-Minute Preflight Runbook.

It is the file `skills/video-sdk/macos/RUNBOOK.md` inside the partner-built Zoom plugin for Claude, which lives in Anthropic's knowledge-work-plugins repository on GitHub. The runbook opens with one instruction: "Use this before deep debugging." It walks through the integration surface, credentials, lifecycle order, event and state handling, and cleanup, and then offers quick probes and a fast decision tree. Priya can work through those checks first and begin deep debugging afterwards.